Aquarium hobbyists type in tank size and test readings, and a dosing calculator on the Claude API replies with a short recommendation. Claude thinks first, and the app discards whatever streams during that phase because the results card has no place for it. The developer cares about one thing: getting the recommendation on screen earlier.

The setting to try is the `display` field on the thinking configuration, set so that nothing readable streams while the model thinks. This can let the final text start sooner.

It does not shorten the reasoning. The thinking runs in full either way, and only the text that follows it can begin earlier. The developer looks up the exact value for his model in Claude's thinking documentation, compares time to first text and time to finish before and after, and runs his eval.